**Q: Python, `anthropic` library. How do I print Claude's text as it arrives?**

Stream it. Call `client.messages.stream()` and then iterate over the `stream.text_stream` attribute in a for loop. This is the approach given in a reference answer in the Claude Cookbook's guide on retrieval augmented generation, published in July 2024. The loop looks like this:

```python
# stream comes from client.messages.stream()
for text in stream.text_stream:
    print(text)
```

The two names to remember are the `client.messages.stream()` method, which starts the streaming request to Claude, and `stream.text_stream`, which is what your for loop reads the text from.